To stop several interviewers from repeating each other's questions, and to let them bring notes on different dimensions to the comparison, Anthropic's small-business plugin recommends a simple table in the interview guide. Each row names a stage, the person or people who interview at it, and the competencies being assessed there. The plugin's job-post-builder skill calls this table the Interview Stage Map.